**`connection_lost` in an mcpdo load summary**

`connection_lost` is the early-stop reason that `mcpdo tools/call --load` reports when the MCP Inspector daemon's connection drops mid-run. The summary covers what completed and is marked like this:

```json
"stoppedEarly": { "reason": "connection_lost" }
```

Calls in flight at the moment of the drop are counted in `errors` and listed under `errorMessages` as `AbortError: load run stopped: <detail>`. The next command revives the connection. A different reason, `consecutive_errors`, applies when the connection stays up but the server keeps failing calls, just as in the CLI.